**Q: My code treats the event right after a tool call as that call's result. It has always worked. Will it survive async tools in Claude Managed Agents?**

Don't count on it. With async tools (beta, select models), the agent keeps working while a call runs, and events from that other work can land between the call and its result. The event types for a call that runs stay the same, but adjacency is no longer something to rely on.

There is a second requirement. A call "waits on you" while it needs a confirmation or a result from your application, and your client has to answer each such call when its event arrives. An existing client might need an update to meet both points.